**Test cases are written; what executes them?**

Having described a few test scenarios for an Agent Skill, an author still needs a means of running them, and at present none is built in. Running them is worth the effort, since Skill effectiveness is measured by evaluations and they serve as the source of truth on that question. The available route is for the developer to build their own evaluation system.